**Q: GraalVM native image with the Anthropic Java SDK: supported or not? If so, since when?**

A: It's supported. Version 3.1.0 of the Anthropic Java SDK (anthropic-sdk-java), released on 2026-10-21, added GraalVM native image support to the client, so 3.1.0 is the version to reach if you build your Java app as a native image. If you're upgrading from a 2.x release, you will pass through 3.0.0, which came out the same day and marked its support for API version `2026-10-21` as a breaking change.

Version 3.1.0 also had one API addition: user profiles gained enforcement status, actions and a filter.